**Tool Search Tool as an alternative to multi-agent design**

The Tool Search Tool lets Claude dynamically discover tools on demand instead of loading all tool definitions upfront. Anthropic says it can reduce token usage by up to 85% while improving tool selection accuracy. In "Building multi-agent systems: When and how to use them" (January 23, 2026), Anthropic advises considering it before adopting a multi-agent architecture, noting that an agent with 15-20+ tools spends significant context and attention understanding its options.